**The incoming message preview**

The preview is the dim single line Claude Code adds to the conversation when a cross-session message arrives from another of your sessions. It carries the sender's name and the first line of the message, cut with `…` when long, and it remains in the conversation afterward. For example:

```text
› Message from @api-worker: Schema migration finished (ctrl+o to expand)
```

Only your view is shortened. Claude reads the full message whether you expand the preview or leave it collapsed.